Sometimes a script cannot be cut off from an API key, a Claude API access token or a self-hosted worker's cloud credentials. A Claude Managed Agents (beta) client in that position should store its user's answer before sending it, and execute a call whose permission is `ask` only when the stored answer permits it. The safeguard is needed because the TypeScript reference custom tool loop accepts a decision from any sender, self-approving scripts included: it keeps the earliest processed `user.tool_confirmation` and disregards the rest.